**Q: I assume that once we connect Shapes to Claude, anyone on the team can ask about any employee's HR record. Is that how it works?**

No, not according to the Shapes listing in the Claude Marketplace. Shapes MCP, the connection that links Claude to your live HR data, is described as respecting the access each person already has. The listing puts it this way: "Your existing Shapes permissions carry through to every conversation, so everyone only sees what they're already allowed to." By that description, connecting Shapes to Claude does not widen anyone's view. Someone who isn't permitted to see a piece of HR data in Shapes would not see it in a Claude conversation either.